BlackRock, S&P Global and LSEG are partners with their own plugins for Claude, separate from Anthropic's Claude for Financial Advisors plugin, which bundles advisor skills and connectors into a single install. When Anthropic announced Claude for Financial Advisors, BlackRock was launching a plugin for Advisor Center. The plugins from S&P Global and LSEG already existed at that point.